Managers at a staffing agency want three things in their internal admin app: to cap what each recruiter spends on Claude, to see where a recruiter's cap comes from, and to answer recruiters who ask for more. The developer is estimating whether that means three separate integrations.

It means one. The Spend Limits API sets a spend limit on each Claude Enterprise member, shows where each member's limit is inherited from, and lets admins review or act on requests for a higher limit. Its eight endpoints sit on two resources: four under `/v1/organizations/spend_limits` and four under `/v1/organizations/spend_limit_increase_requests`. All of them take an Enterprise Admin API key.

The type of organization has to be confirmed first. The API is available to Claude Enterprise organizations only, so an agency whose account is a Claude Platform (Claude Console) organization can't build on it.